A senior patent attorney receives a finished search report from a junior colleague and has to sign off on it by Friday. She does not need a new search. She needs to know whether the queries were sound and whether the cited documents hold up.

The patent-search-report-reviewer skill in the Patsnap IP Plugin, Patsnap's plugin for Claude, is written for reports that already exist. It reviews and quality-checks several kinds: patent search reports, novelty and inventive-step reports, FTO (freedom-to-operate) reports, EoU reports (on products that may use one's own patents) and invalidity search reports. Among the things it checks are the search terms and queries, the selected references and the original evidence.

The search terms and queries cover her first concern, and the references and original evidence cover her second.